**Does listing deployments tell me when each one runs next, or do I have to evaluate the cron string myself?**

The listing can tell you. In Anthropic's example response for the Claude API's List Deployments endpoint (`GET /v1/deployments`, Managed Agents beta), the deployment's `schedule` object looks like this:

```json
{
  "expression": "0 9 * * 1-5",
  "timezone": "America/Los_Angeles",
  "type": "cron",
  "last_run_at": "2026-03-16T16:00:09Z",
  "upcoming_runs_at": [
    "2026-03-17T16:00:00Z",
    "2026-03-18T16:00:00Z"
  ]
}
```

Its `type` is `"cron"`, `expression` holds the cron expression and `timezone` names the time zone. The `last_run_at` timestamp records the latest run, and `upcoming_runs_at` is an array of the run times still ahead, which is what you are after.